# Worked example: following one hostname through Claude apps gateway on AWS

Suppose a platform team adapts Anthropic's AWS example deployment of Claude apps gateway, bearing in mind that it is a working example and not a supported production deployment. The team picks `gateway.corp.example` as the TLS hostname that developers' Claude Code clients will use.

The name first goes into DNS. Following the typical pattern, the team creates it as an internal name in a Route 53 private hosted zone and points it at the internal Application Load Balancer. Next it needs an ACM certificate for `gateway.corp.example`; the team may import one or have AWS Private CA issue it.

Sign-in uses the same name. The redirect URI pattern for the Okta web application is `https://<gateway-host>/oauth/callback`, so the team registers:

```
https://gateway.corp.example/oauth/callback
```

Had the company used a different identity provider, that would be fine too, because Okta is just the example and the gateway works with any provider that is OpenID Connect (OIDC) compliant.

The OIDC client secret is stored in AWS Secrets Manager. It is one of three secrets there, together with the JWT signing key and the Postgres URL.

Once deployed, a Claude Code client opens an HTTPS connection to the hostname and reaches the load balancer, which fronts the gateway container. That container runs in private subnets, either as an Amazon ECS service on AWS Fargate or as an Amazon EKS Deployment, and its image was pulled from the team's Amazon ECR repository at deploy time.